Requests from other nonprofit leaders, who wanted Justin Steele to run funder matches on their behalf, showed him that his prospecting prototype could become a product. He teamed up with Karibu Nyaggah, his business school classmate of 25 years, and they brought in a hired developer to turn the prototype into something real. Building began in April 2025, and the result was Kindora.